Finding the gaps in an idea while it is still easy to change, and seeing directions one had not thought of, are two benefits Anthropic claims for brainstorming in Claude Cowork. They come from giving the model real material: the files a user has shared and the tools the user has connected are available as the talk goes on. A further benefit depends on starting the task in that same conversation, since Claude Fable 5 then holds the agreed goal, named constraints and earlier decisions.